**Handover checklist for an engineer joining an EFS storage project**

You are taking over Admin API automation for customer-owned storage on Google Cloud Storage. This Enterprise Frontier Safeguards (EFS) feature, in beta, stores a workspace's Sealed Safety Data in a bucket in your company's cloud account. The project has some cURL snippets, a few `ant` CLI commands and a Rust program. Confirm each item below before you send a request.

- [ ] **Your account has the admin role.** The requests need an access token whose account holds that role.
- [ ] **Your token has the `org:admin` scope.** No setup request is exempt from this, in any of the three clients.
- [ ] **The cURL snippets can find the token.** They read `$ANTHROPIC_AUTH_TOKEN` and place it in the bearer header, so export the variable first. The header line looks like this:

  ```bash
  -H "authorization: Bearer $ANTHROPIC_AUTH_TOKEN"
  ```

- [ ] **`ANTHROPIC_API_KEY` is unset** wherever `ant` or the Rust program runs, because both send the API key if it is set alongside the token.
- [ ] **The Rust dependency has the `admin` feature.** That feature is what switches on the Rust SDK's Admin API methods. To add it, run:

  ```bash
  cargo add anthropic --features admin
  ```

- [ ] **You know where refusals are explained.** If the API turns down an `ant` command, the whole response body appears in the CLI's output. Search it for `error.details.error_code`. In the Rust program, the error's text lacks the body, so use `error_code()` on the API error.